**Debugging a long Claude Managed Agents session, and I want a quick Go dump of each event's kind and ID. Do I have to track pages myself?**

The Anthropic Go SDK does the paging. `client.Beta.Sessions.Events.ListAutoPaging` takes the session ID and `anthropic.BetaSessionEventListParams{}` and returns an iterator over the session's events. Advance it with `Next()`, read each item with `Current()`, and use the `Type` and `ID` fields for your dump.

```go
iter := client.Beta.Sessions.Events.ListAutoPaging(ctx, session.ID, anthropic.BetaSessionEventListParams{})
for iter.Next() {
    event := iter.Current()
    fmt.Printf("%s: %s\n", event.Type, event.ID)
}
if err := iter.Err(); err != nil {
    panic(err)
}
```

Keep the final block. Errors are reported through `iter.Err()`, which you check once the loop has ended. This is the polling approach to events, as opposed to holding a stream open with `StreamEvents`.